# Design note: metadata discovery around a C# MCP server

A protected MCP server built on the MCP C# SDK and ASP.NET Core JWT bearer authentication deals with two metadata documents, one that it publishes and one that it reads.

**The document the server publishes** is the Protected Resource Metadata (PRM), which lists the resource URL, its authorization servers, and its supported scopes. `AddMcp`, chained after `AddAuthentication(JwtBearerDefaults.AuthenticationScheme).AddJwtBearer(...)`, serves it from `options.ResourceMetadata = new() { Resource = mcpServerUrl, AuthorizationServers = { issuer }, ScopesSupported = ["mcp:tools"] }`. A server reachable at `http://localhost:3000/mcp` exposes it at `/.well-known/oauth-protected-resource/mcp`.

**The pointer to the PRM** travels in the `WWW-Authenticate` header of the `401` response. We write that response ourselves for two reasons: the SDK's built-in challenge names no `scope`, and a proxy in front of the server can make its `resource_metadata` URL incorrect.

```csharp
var resourceMetadataUrl = $"{serverOrigin}/.well-known/oauth-protected-resource{mcpPath}";

// inside options.Events = new JwtBearerEvents { ... }
OnChallenge = context =>
{
    context.HandleResponse();
    var error = context.AuthenticateFailure is null ? "" : "error=\"invalid_token\", ";
    context.Response.StatusCode = StatusCodes.Status401Unauthorized;
    context.Response.Headers.WWWAuthenticate =
        $"Bearer {error}scope=\"mcp:tools\", resource_metadata=\"{resourceMetadataUrl}\"";
    return Task.CompletedTask;
},
```

Both `serverOrigin` and `mcpPath` come from the URL that clients connect to. The `invalid_token` error is included only when authentication failed.

**The document the server reads** is the authorization server's own metadata. We give its full address to `AddJwtBearer`:

```csharp
options.MetadataAddress = "https://auth.example.com/.well-known/oauth-authorization-server";
```

We rejected the `Authority` option because OpenID Connect Discovery metadata is the only kind it looks for.